**Q: My hunch is that web search and MCP servers slip past the OpenShell sandbox policy entirely. True for the openshell-policy quickstart?**

True. `web_fetch`, `web_search` and MCP servers run on Anthropic's side, outside any sandbox policy. The openshell-policy quickstart in anthropics/claude-quickstarts therefore says to turn both web tools off and give the agent no MCP servers. Its dispatcher service reads the agent as the session resolved it, overrides included, and refuses the session if any of these is on.

Setting `profiles.<name>.outside_routes: true` accepts them for that profile. Doing so also accepts a way out that is not governed by the ceiling, the signed file that sets the most network access the agent's sessions may hold.